Listing models and calling Claude lead to different installs for a Go developer on Amazon Bedrock (`bedrock-runtime`). The model-listing example from Anthropic additionally requires AWS's Bedrock client, fetched with `go get github.com/aws/aws-sdk-go-v2/service/bedrock`. For the calls to Claude themselves, the thing to install is the `bedrock` package inside the Anthropic Go SDK:

```bash
go get github.com/anthropics/anthropic-sdk-go/bedrock
```